**Is a Marketplace subscription the whole setup?**

*Our admin just subscribed through Google Cloud Marketplace and told me we're good to go with Claude Models on Google Cloud (Anthropic managed). Anything left?*

Possibly two things. First-time setup of Claude Models on Google Cloud (Anthropic managed) has three parts, and the subscription is one of them:

- a Google Cloud Marketplace subscription,
- two services that have to be enabled,
- an Anthropic organization.

Ask your admin whether both services are enabled and whether the Anthropic organization exists. The last item is easy to overlook when credentials, IAM access control and billing all come from Google, but Anthropic operates this API, and an Anthropic organization is part of the setup. Anthropic's documentation page for the platform walks through the steps.